`ANTHROPIC_API_KEY` is an environment variable that the Claude SDK and the `ant` CLI use whenever it is set. In that case they don't look for a CLI sign-in (the access token stored by `ant auth login`) or for Workload Identity Federation (short-lived tokens for CI, servers, and clusters). The variable is itself outranked by a credential that your code passes to the SDK.